Load testing is next for a quiz-night question generator, and its author has written a small stand-in server that returns canned answers. To send traffic there, she has been editing entries in her machine's hosts file before each run.

The Anthropic Python SDK has a setting for the server address. Passing `base_url` to the `Anthropic` constructor points the client at a different server, port included:

```python
from anthropic import Anthropic

client = Anthropic(
    base_url="http://my.test.server.example.com:8083",
)
```

If she would rather leave the code untouched, the `ANTHROPIC_BASE_URL` environment variable does the same job. She can set it in the shell that launches the load test and keep constructing the client as plain `Anthropic()`:

```bash
export ANTHROPIC_BASE_URL="http://my.test.server.example.com:8083"
```